Catching up on conversations involves two tools. For email, the relevant activity is recent inbox messages, threads that have new replies, and messages with action items or questions aimed at the user, which get flagged. For chat, it is mentions of the user (found with the search `to:me`), recent activity in the user's channels, threads they took part in, and new messages in key channels. Collecting these items is what the digest skill in Anthropic's Enterprise Search plugin asks of Claude for those two sources.